Matching Claude Fable 5.2 at `high` effort took a little over half its cost per solved task in one Anthropic coding test. The test used 463 SWE-bench Pro subset problems whose reference solutions pass without network access. The cheaper model climbed from 93.1% for $0.22 USD at its default effort, to 95.5% for $0.30 USD at `high`, to 96.5% for $0.75 USD at `xhigh`, where it drew level. That model, less costly at a similar pass rate, was Claude Opus 5.5.